An accounting software vendor's onboarding job has a hard-coded list ID. One morning, recording a new customer as eligible for zero data retention (ZDR) on the Claude API starts failing with a `400` error.

One cause to check is retirement. Anthropic can retire a version of its ZDR eligibility list, and marking an end customer with a retired version's ID returns `400`. Match the customer against the newest version, then mark their user profile with that version's ID. In the Python SDK, this is a beta call; replace both IDs with your own:

```python
client = anthropic.Anthropic()

profile = client.beta.user_profiles.update(
    "uprof_011CZkZCu8hGbp5mYRQgUmz9",
    policy_attestations={
        "efs_edc_20261119": {
            "type": "list",
            "eligibility_list_id": "elst_011CZkZEw1jJdr7oATSiWoB2",
        },
    },
    betas=["platform-efs-attestation-2026-11-05"],
)
```

A missing beta header or an unpublished `elst_` ID also returns `400`.